**Q: I added a helper tool that only feeds image bytes to my MCP app widget. How do I stop Claude from seeing it among its tools?**

Mark the helper tool with `_meta.ui.visibility: ["app"]`. According to the payload-budgeting reference of the `build-mcp-app` skill (mcp-server-dev plugin, anthropics/claude-plugins-official), that setting keeps the tool from appearing in Claude's tool list. The advice applies to helper tools that serve heavy assets, such as geometry, image bytes or other blobs, which the widget needs and Claude doesn't. The widget fetches those assets after mount through `app.callServerTool`, as in `await app.callServerTool({ name: "get-topojson", arguments: { level } })`, instead of receiving them in the main tool result.